Approving or rejecting a paused tool call in a Claude Managed Agents session takes two values: the tool-use event's `id()` and a verdict. A Java client passes the first as `toolUseId` and the second as `result`, choosing between `ALLOW` and `DENY`. In the Anthropic Java SDK both go into a `BetaManagedAgentsUserToolConfirmationEventParams`, delivered by `client.beta().sessions().events().send`. A small helper covers either outcome and is invoked as `confirm.accept(call.id(), false)` to deny.

```java
BiConsumer<String, Boolean> confirm = (toolUseId, allow) ->
    client.beta().sessions().events().send(session.id(), EventSendParams.builder()
        .addEvent(BetaManagedAgentsUserToolConfirmationEventParams.builder()
            .toolUseId(toolUseId)
            .result(allow
                ? BetaManagedAgentsUserToolConfirmationEventParams.Result.ALLOW
                : BetaManagedAgentsUserToolConfirmationEventParams.Result.DENY)
            .build())
        .build());
```